**Q: Where do Travis Bryant's daily time savings with Claude Cowork come from?**

Bryant, who heads US mid-market go-to-market at Anthropic, says most of the time he saves falls into about 90 minutes of small daily wins, which he also calls micro-optimizations. He gives two examples. Each morning, a scheduled task in Claude Cowork runs a skill that scans his Google Calendar and books a conference room for any external meeting that is missing one. A second skill handles customer call prep before each meeting. It pulls spend from BigQuery and pipeline status from Salesforce into a brief that is waiting for him when he opens his laptop.